**Two dates that are easy to swap on a tunnel request**

`2026-10-21` and `2026-06-22` both appear on calls that manage MCP tunnels on Claude Platform (research preview), in different places. The October date stands alone as the value of `anthropic-version`. The June date ends the beta name sent in `anthropic-beta`. A bearer token exchanged through Workload Identity Federation completes the set, which the Tunnels REST API requires each time and which does not apply to Claude Enterprise tunnels:

```http
anthropic-beta: mcp-tunnels-2026-06-22
anthropic-version: 2026-10-21
Authorization: Bearer <token>
```